The `reader` in the GL Reconciler managed-agent template, from Anthropic's anthropics/financial-services repository, is the tier that opens untrusted counterparty and custodian statements. What it passes back is restricted: it returns JSON only, that JSON is capped in length, and it must conform to a schema. The script `scripts/validate.py` performs the validation of the `reader`'s output.